Hannah, a recruiter, has several similarly named job-posting workflows in Claude. She wants the one that company leadership distributed, and she would like to read what it does before relying on it.

The **Customize > Skills** page in Claude handles both needs. Skills are packaged workflows that Claude can use, and in a Team or Enterprise organization an owner can provision one, meaning distribute it to everyone through organization settings. Owner-provisioned skills are marked with a visual indicator that distinguishes them from other skill types, such as her personal skills or ones a colleague shared. Hannah looks for that marking to pick out the official job-posting skill. She then clicks the skill to preview its contents and description. The preview works for any skill on the page, so she can compare it with the others the same way.